The `cma-sandboxes` Helm chart for Claude Managed Agents (beta) has prerequisites at two levels. The Kubernetes cluster needs the Agent Sandbox controller (the Agent Sandbox add-on on Google Kubernetes Engine), nodes that run gVisor, and a network plugin that enforces NetworkPolicy. Your own namespace needs Restricted Pod Security Standard labels, a Secret that holds the environment ID and environment key, and the TLS certificate for the dispatcher, which polls for work.